Nonprofits hold sensitive information about the people they serve, and Anthropic states that by default it does not train its models on an organization's data. Decisions about who gets access and which connectors are usable rest with the nonprofit's admins, Anthropic says, while security and compliance documentation sits in the Anthropic Trust Center. Anthropic described these safeguards for Claude for Nonprofits on October 26, 2026.